**Claude Managed Agents: what moves to your client when leaving the Agent SDK**

Claude Managed Agents (beta, header `managed-agents-2026-04-01`) runs the agent loop in Anthropic's infrastructure, whereas the Claude Agent SDK runs it in a process you operate. That shift has a cost: several things the SDK handled automatically become your client's job. The list is plan mode, output styles, slash commands, the `PreToolUse` and `PostToolUse` hooks, and the `max_turns` option (`maxTurns` in TypeScript). A migration plan should include client-side work for whichever of these the old agent used.